Secret scanning is the practice of checking source control repositories for secrets that were committed by accident. Repositories for projects that use the Claude API should be checked regularly. When scanning is incorporated into the development workflow, it can catch and prevent the accidental exposure of Claude API keys and of other sensitive information held in code repositories.